# Reading the Top Half of an `ant apply` Workflow, Line by Line

The GitHub Actions job below keeps Claude API resources (agents, environments, skills, memory stores, deployments and vaults) in sync with repository files. It runs `ant apply`, which needs `ant` CLI 1.30.0 or later and records resource IDs in a lockfile, `claude-lock.json`. The install and lockfile-commit steps are omitted.

```yaml
on:
  push:
    branches: [main]
    paths-ignore: [claude-lock.json]

jobs:
  apply:
    runs-on: ubuntu-latest
    environment: agents-prod
    concurrency: ant-apply
    permissions:
      id-token: write
      contents: write
    env:
      ANTHROPIC_FEDERATION_RULE_ID: fdrl_...
      ANTHROPIC_ORGANIZATION_ID: 00000000-0000-0000-0000-000000000000
      ANTHROPIC_SERVICE_ACCOUNT_ID: svac_...
      ANTHROPIC_IDENTITY_TOKEN_FILE: /tmp/gha-jwt
    steps:
      - uses: actions/checkout@v5
        with:
          ref: main
      - name: Fetch GitHub OIDC token
        run: |
          curl -fsS -H "Authorization: Bearer $ACTIONS_ID_TOKEN_REQUEST_TOKEN" \
            "$ACTIONS_ID_TOKEN_REQUEST_URL&audience=https://api.anthropic.com" \
            | jq -r .value > "$ANTHROPIC_IDENTITY_TOKEN_FILE"
      - name: Apply
        run: ant apply --yes .
```

**`paths-ignore`.** The job ends by pushing the lockfile to `main`. Ignoring that path keeps the push from starting the workflow again.

**`environment`.** Protect `agents-prod` in GitHub with required reviewers and restrict it to `main`.

**`concurrency` and `ref: main`.** Applies must run one at a time. The command's own guard blocks a second run only if one user starts both on one machine with one lockfile, so the job setting does the serializing. Checking out the tip of `main` means a queued run starts from the lockfile commit of the run before it.

**`permissions`.** `id-token: write` lets the job request its identity token, and `contents: write` lets it push the lockfile commit.

**`env`.** The four variables configure Workload Identity Federation, which the job uses in place of a stored API key. They name the federation rule, the organization, the service account and the file that holds the token. The `curl` step fills that file with GitHub's OIDC token for the audience `https://api.anthropic.com`.

**The final dot.** It names the project directory. Without it, `ant apply --yes` reconciles only what the lockfile already tracks, and a newly merged resource file is skipped.